Say you run a Claude Enterprise MCP tunnel on your own server certificate and would now prefer that the tunnel stack's setup component issue and renew the proxy's certificate. That means moving to another certificate option, such as "your own CA", where you still create the certificate authority (CA) and its key sits in the deployment. For an install that is already running, a change of certificate option is carried out through a second install, which takes the place of the first.